**How close are we to our per-minute token limits?**

*We run more than one Claude model in production. Is there a view of headroom against the limits for each?*

There is a separate rate limit use section on the Usage page of the Claude Console (platform.claude.com/usage). It visualizes input and output tokens per minute against the overall rate limit: ITPM (input tokens per minute) for input and OTPM (output tokens per minute) for output. The display is per model. To switch, click the dropdown in the upper left corner of that section and pick another model, and its rate limit metrics appear. Step through your production models that way to compare headroom. Access requires the Developer, Billing, or Admin role.